Samuel is chief of staff at a consulting firm and loses hours each week hunting for past calls, digging out recordings and writing follow-up notes. He would like Claude to take this on, but he doesn't know whether Zoom's MCP servers suit the job or how to arrange things safely.

The Zoom plugin in Anthropic's `anthropics/knowledge-work-plugins` repository covers both questions with `/setup-zoom-mcp`. That workflow decides when Zoom MCP fits and sets up a safe Claude workflow. The example in the plugin's README names the same three chores:

```text
/setup-zoom-mcp I want Claude to search meetings, pull recording resources, and create follow-up docs
```

Samuel can state his own goal after the command in the same way. The skill behind it is `skills/setup-zoom-mcp/SKILL.md`.